A subtitle-cleanup service has its agent repeat the corrected text in its final message, then scrapes that message to rebuild a file. The developer would prefer to fetch the actual file that the agent produced.

With Claude Managed Agents (beta), files the agent writes to `/mnt/session/outputs/` become available through the Files API, scoped to the session. The Python code lists the session's files, takes an ID, downloads the content and saves it:

```python
files = client.beta.files.list(
    scope_id="sesn_abc123",
    betas=["managed-agents-2026-04-01"],
)

content = client.files.download(files.data[0].id)
content.write_to_file("output.txt")
```

Listing uses `client.beta.files` with the beta header because the `scope_id` filter requires it, while the download goes through `client.files.download`. The example takes the first entry in `files.data`; when a session has several files, each entry's `filename` helps pick the right ID.